The memory tool's data handling statuses on Claude Platform apply to one endpoint: `/v1/messages` with the `memory` tool. Requests of that kind are eligible for zero data retention (ZDR), with restrictions applying to Covered Models, and are eligible for HIPAA readiness. The memory tool lets Claude keep information in files across conversations, and `/v1/messages` is the Messages API endpoint through which it is used.